A user's list of protected credential files and an organization's list don't replace one another in Claude Code. The arrays from all settings scopes loaded in a session are combined, apart from `mask` entries in project and local settings, which Claude Code discards. Writing the paths takes no new syntax either, since they accept the prefixes already used by the `sandbox.filesystem.*` settings. The array that behaves this way, shielding files and directories from sandboxed commands, is `sandbox.credentials.files`.